Tracking down who owns a song's rights normally takes a music-licensing agent only a few lookups. For obscure tracks, though, this Claude API agent hops from catalogue to catalogue without ever concluding.

The danger here is a loop that keeps going, so calls are the thing to count. The stop is a cap on calls per task, enforced by the application's code and invisible to Claude. The signal is a last-call message: on the turn before the cap, the application tells the model that its next call is its last, so it answers rather than being cut off.

The developer sets the cap above what healthy lookups need and checks the eval. Before adding the last-call message, the developer reads the target model's migration guidance, since some models treat harness text inside or straight after a tool result as a possible prompt injection.